With a demo at three o'clock, the developer of a warehouse stock Q&A bot needs to know whether the eval now running will end in time. He has been guessing from how long yesterday's run took.

He can ask directly. In `/claude-api hillclimb`, the flow that improves a Claude app against a fixed eval, the eval scaffold's runner reports on itself while it works in the background. Every 30 seconds it prints a progress line in this form:

```
k/N done ... ~Ns left
```

The line gives the amount finished and a rough number of seconds remaining. The runner also mirrors it to `vN/progress.txt` in the round's directory. When the developer asks how the run is going, the flow answers from that progress line in a single line, and he can open `vN/progress.txt` to read it himself.